To get a tidy list into one message, a developer of a community-theatre rehearsal planner has been joining cast names with semicolons. She does this because pressing Enter in her terminal fires off whatever she has typed to the agent.

The workaround is unnecessary. In the input line of `ant beta:sessions connect <session-id>`, the Anthropic CLI command that attaches a terminal to a Claude Managed Agents session, two key combinations insert a newline without sending: Alt+Enter and Ctrl+J. Either one lets her put each actor on a separate line:

```text
Move these to Thursday:
Priya
Tomasz
Ines
```

She presses Alt+Enter or Ctrl+J after each of the first three lines. After the last line she presses Enter alone, which sends the whole input as a `user.message` event.